**In-process teammates follow the lead's permissive modes**

An in-process teammate in a Claude Code agent team, unless it is in plan mode, runs in the lead session's permission mode while the lead is in `acceptEdits`, `auto`, or `bypassPermissions`. Switching the teammate to Manual doesn't alter that, even if its status bar reads Manual. To make it ask before editing, press Enter on the `main` row in the agent panel and put the lead in Manual mode too. The lead then asks as well, and so does any other teammate in Manual mode. Agent teams are experimental (`CLAUDE_CODE_EXPERIMENTAL_AGENT_TEAMS=1`).